`text`, `tool_use` and `thinking` are content block types that can appear together in one streamed Claude message, and they differ in how they survive an interruption. A `tool_use` block or a `thinking` block cannot be partially recovered. The point from which a Messages API stream can be resumed is the most recent `text` block. Recovery logic therefore has to check content types. Streams with structured outputs or strict tools follow a stricter rule: discard the partial output and send the request again.